`client.beta.environments.work.stop()` in the Anthropic Python SDK takes the work item ID as its first argument and the environment as `environment_id`, and it asks a self-hosted Claude Managed Agents worker (beta) to end that session. Read `work.state` on the result to see the item's state. Set `ANTHROPIC_WORK_ID` to the target item's ID first: the call runs in operations tooling, off the worker host, where the variable isn't populated automatically.

```python
import os

import anthropic

client = anthropic.Anthropic()

work = client.beta.environments.work.stop(
    os.environ["ANTHROPIC_WORK_ID"],
    environment_id=os.environ["ANTHROPIC_ENVIRONMENT_ID"],
)
print(work.state)
```